**Counting pull requests created through MCP tools**

Pull requests and merge requests opened through an MCP (Model Context Protocol) tool were missing from Claude Code's OpenTelemetry count while it tracked only shell commands. Version 2.1.129 (May 6, 2026) brought the MCP route into the total alongside the shell route. The metric that reports this number is `claude_code.pull_request.count`.